**Submitted a Claude Message Batch from Python. How do I know it's done, and where are the replies?**

A Message Batch has been processed once its `.processing_status == 'ended'`. From that point, the Anthropic Python SDK gives you the results through `client.messages.batches.results()`, which takes the batch ID. Loop over what it returns, and check each entry's result type before reading the message:

```python
import anthropic

client = anthropic.Anthropic()
batch_id = "batch_abc123"
result_stream = client.messages.batches.results(batch_id)
for entry in result_stream:
    if entry.result.type == "succeeded":
        print(entry.result.message.content)
```

The two checks work at different levels. `processing_status` belongs to the batch as a whole, while `entry.result.type` belongs to a single entry. For entries marked `"succeeded"`, the reply is in `entry.result.message.content`.